**I assumed my agent would need a vector DB, a keyword search engine and a graph store next to MongoDB. True?**

No. The MongoDB Atlas cookbook for Claude Managed Agents covers four kinds of retrieval with one engine. Each is a Python function that builds a plain aggregation pipeline:

| Pattern | Builder | MongoDB stage |
|---|---|---|
| Vector search | `build_vector_pipeline` | `$vectorSearch` |
| Full-text search | `build_lexical_pipeline` | `$search` |
| Hybrid search | `build_rank_fusion_pipeline` | `$rankFusion` |
| Graph traversal | `build_graph_pipeline` | `$graphLookup` |

The hybrid builder merges vector and full-text results by reciprocal rank fusion (RRF). Its `$rankFusion` stage needs MongoDB 8.0 or later, so check the version if you point at an older self-hosted server. All four patterns work on the same documents that the agent reads and writes.